**My OAuth callback route crashes with a KeyError on `code` for some Claude sign-ins. Why is it missing?**

*Python back end. Most users get through fine.*

Those are error redirects, such as the one sent when a user declines. In Sign in with Claude (a Beta Service), `auth.claude.com` returns the browser to your redirect URI in one of two shapes. An approval brings a one-time `code`, along with `iss` (the sign-in's issuer) and `state`:

```text
https://app.example.com/claude/callback?code=AUTH_CODE&iss=https%3A%2F%2Fidentity.anthropic.com%2Fusers&state=RANDOM_STATE
```

A decline replaces the code with `error=access_denied` and an `error_description`, while `iss` and `state` are still there:

```text
https://app.example.com/claude/callback?error=access_denied&error_description=the+user+declined+the+request&iss=https%3A%2F%2Fidentity.anthropic.com%2Fusers&state=RANDOM_STATE
```

Verify `state` and `iss`, look for `error`, and read `code` only after those checks pass.